Should the partner click something too? A developer at a wine-club subscription service is drafting an email asking a vineyard cooperative to approve the use of its Claude API key in the club's agent sandboxes. With Claude Managed Agents (beta), the cooperative has no setting to change. The work happens in the organization that runs the session:

1. Find the ID of the organization that owns the credential.
2. Have someone with the admin role open the Security page of the Claude Console (platform.claude.com/settings/security) and add the ID under **Trusted organizations for sandboxes**, which holds up to 20.
3. Start a new session, because sandboxes that are already running don't get the change.

Add the cooperative only if you trust it with everything in your sandboxes, since malicious code there can send it your data. The list is unavailable to some organizations, including those on Claude Platform on AWS.